**Q: I stored some Bundle and Bundle target IDs from the Claude Tag API a while back. They look properly formed, yet some now give 404. What could cause that?**

In the Claude Tag API (beta, Claude Enterprise only), the causes depend on the kind of ID.

A valid Bundle ID (`capp_`) returns `404` when the Bundle doesn't exist or is owned by a different organization. That `404` takes priority: a well-formed request receives it even when it has other errors too.

A valid Bundle target ID (`btgt_`) returns `404` in three situations: the target belongs to another Bundle, it was detached, or the channel or workspace it names is no longer set up in Claude Tag.